Rafael wants to try background summarization for a travel-planning chatbot and needs to know which settings he has to choose before his first test run.

He can start from `InstantCompactingChatSession`, a Python class defined in the Claude Cookbook recipe "Session memory compaction", which uses the Anthropic SDK and `claude-sonnet-4-6`. The class keeps a conversation summary, called session memory, ready in the background. Its constructor takes a system prompt and three token thresholds, each with a demo default:

```python
def __init__(
    self,
    system_message="You are a helpful assistant",
    context_limit: int = 12000,
    min_tokens_to_init: int = 7500,
    min_tokens_between_updates: int = 2000,
):
```

With these values, the first summary starts at 7500 tokens, later refreshes need 2000 new tokens, and compaction happens at 12000. Rafael can pass his own `system_message` describing a travel planner and leave the three thresholds unchanged while he experiments.